**For a last-resort handler at the top of a worker, which single class covers the most? We call Claude from Java, Ruby, and PHP.**

Use `AnthropicException` in Java, `APIError` in Ruby, and `APIException` in PHP, but know that their coverage isn't equal.

In the Claude API Java and Ruby SDKs, the catch-all handles error responses, error events in a stream, client timeouts, and connection failures, including a connection that drops in mid-stream.

PHP's `APIException` handles all of those except the mid-stream drop. That case raises the HTTP client's own exception or nothing at all. Your PHP worker needs separate handling for it, plus a check that a `message_stop` event arrived, because a server that closes the connection ends the stream with no error.